**Reviewing a teammate's pull request that adds Field monitor. The deployment has `vault_ids: []` although the agent writes to Notion. Did they delete something by accident?**

No, that line matches the template. In the Claude Managed Agents Field monitor quickstart, the deployment named `Weekly field digest` ships with an empty vault list:

```yaml
name: Weekly field digest
agent: "./agent.md"
environment_id: "./environment.yaml"
vault_ids: []
```

Your instinct about Notion points at a real contrast. The agent definition does declare a Notion MCP (Model Context Protocol) server, the connection it uses to reach Notion:

```yaml
mcp_servers:
  - name: notion
    type: url
    url: https://mcp.notion.com/mcp
```

So the server is declared in the agent file, while the deployment as shipped lists no vault IDs at all. Your teammate copied the empty brackets faithfully.